An acidic isoelectric point is the usual expectation for a helical de novo binder panel, placing it beside anakinra, ecallantide, desirudin and all the de novo and scaffold proteins used as references, whose computed pI values ran from 4.04 to 6.75. Antibody-derived proteins mostly lay on the other side: of ten, nine were basic at pI 7.9–9.2, and only brolucizumab (4.9) was not. That expectation and the figures behind it are stated in Anthropic's binder-gauntlet back-tests page, `backtests.md`.